# Observing hooks in the Claude Agent SDK for TypeScript

Hooks in the Claude Agent SDK for TypeScript run on named events in a session, such as `UserPromptSubmit`, `SessionStart` or `PreToolUse`. Three releases affect what a hook author can observe and when a hook fires.

The first concerns visibility from the host application. Version 0.2.89 introduced the `includeHookEvents` option. With it enabled, the SDK produces three lifecycle messages for all hook event types: `hook_started`, `hook_progress` and `hook_response`. A host can use them to log or display hook activity.

```ts
const options = { includeHookEvents: true };
```

The second concerns why a session ended. The `ExitReason` type lists the possible causes, and version 0.2.79 added `'resume'` to it. A hook can therefore tell a session end triggered by a resume from other endings, and a cleanup hook might, for instance, behave differently in that case. Code that switches over `ExitReason` values and was written before 0.2.79 needs a branch for the added value.

The third concerns messages that should not reach a hook at all. An `SDKUserMessage` with `shouldQuery` set to `false`, an optional field from version 0.2.110, is appended to the conversation without prompting an assistant turn. That release fixed such messages wrongly firing `UserPromptSubmit` hooks, and also fixed them triggering auto-title generation and prompt suggestions. A developer who appends context this way should not count on a `UserPromptSubmit` hook to process it.